Getting `/workspace` files off a sandbox in self-hosted Claude Managed Agents on Kubernetes has a direct route and a fallback. Directly, run `kubectl -n cma exec "$SANDBOX" -c worker -- tar -C /workspace -cf - . > "$SANDBOX.tar"`, where `$SANDBOX` is the sandbox's name. When no pod is found, have `jq` turn the sandbox's pod template into a temporary pod with a read-only mount of the claim `workspace-$SANDBOX`. Once that pod, `copy-workspace-$SANDBOX`, is created and ready, archive the files and remove it:

```bash
kubectl -n cma exec "copy-workspace-$SANDBOX" -- tar -C /workspace -cf - . > "$SANDBOX.tar"
kubectl -n cma delete pod "copy-workspace-$SANDBOX"
```